**Claude Fable 5.2 seems to read nearly everyone's thinking, so I figured I could escalate from Claude Opus 5.6 to it. True?**

Not with the reasoning intact. No other model reads Claude Opus 5.6's `thinking` blocks, and that includes Claude Fable 5.2, Claude Mythos 5.2 and Claude Sonnet 5.6. For Claude Sonnet 5.6's blocks, Claude Opus 5.6 is the only other reader.

One move away from a 5.6 model therefore keeps the reasoning: Claude Sonnet 5.6 to Claude Opus 5.6. Every other move away from either is a downgrade, in which the blocks are dropped for that request (`model_binding_mismatch`) and the request still succeeds. This behavior of the 5.6 models has not yet been observed directly.